Recruiters wait too long for the job descriptions that their hiring tool writes with Claude Opus 5. The tool's developer is willing to change models and wants to know how each candidate stands for higher-speed output.

Fast mode, which offers up to 2.5x higher output tokens per second at premium pricing, supports five models with differing status:

| Model | ID | Fast mode status |
| --- | --- | --- |
| Claude Fable 5.2 | `claude-fable-5-2` | Available |
| Claude Mythos 5.2 | `claude-mythos-5-2` | Available |
| Claude Opus 5.5 | `claude-opus-5-5` | Available |
| Claude Opus 5.6 | `claude-opus-5-6` | Available on Claude Models on Google Cloud (Anthropic managed) and Claude Models on Google Cloud (Google managed) |
| Claude Opus 5 | `claude-opus-5` | Research preview |

Staying on Claude Opus 5 means using a research preview. Moving to Claude Opus 5.5 puts the tool on a model where fast mode is available. Platforms vary by model, and some models also need the `fast-mode-2026-02-01` beta header in Messages API requests.